To help a customer diagnose and fix one particular problem, a knowledge base article can be titled with what the customer sees and then move through five sections. Symptoms lists what the user observes. Cause gives a short, non-jargon explanation. Solution holds the primary fix as Option 1 and a fallback as Option 2. Prevention explains how to avoid a repeat, and Still Having Issues? says how to get help.

```
## Symptoms
## Cause
## Solution
### Option 1: [Primary fix]
### Option 2: [Alternative if Option 1 doesn't work]
## Prevention
## Still Having Issues?
```

That layout is the troubleshooting template of `/kb-article`, a skill in Anthropic's customer-support plugin (knowledge-work-plugins repository).